Hundreds of crafters have logged in to a knitting-pattern marketplace with their Claude accounts, yet the developer sees no lasting links for any of them in the Claude Console and suspects a bug.

The likely explanation is how signing in with Claude (a Claude Platform beta) works. The lasting link, called a sign-in connection, is created by Anthropic only when a user signs in and approves offline access, the permission that lets an app keep its access. A sign-in without offline access produces no connection at all, so there is nothing to list.

If the marketplace wants ongoing links, its users need to sign in with offline access and approve it. From then on, the tokens issued at that sign-in, along with the tokens from every later refresh, belong to the resulting connection.